An undo button in a 3D-print preparation agent removes the last few exchanges and lets the user try another approach. The developer worries that each undo forces the lengthy printer and material instructions to be processed at full price again.

Prompt caching on the Claude API is a prefix match: a change invalidates everything after it, and the prompt renders as `tools`, then `system`, then `messages`. An explicit breakpoint on the final block of the static system prefix therefore sits ahead of anything an undo touches. It gives the expensive shared part a guaranteed read point that survives whatever later happens in `messages`.

```json
"system": [
  {"type": "text", "text": "<printer and material instructions>", "cache_control": {"type": "ephemeral"}}
]
```

Because tools render first, this marker caches the tool definitions along with the system text. Where automatic caching is available, a top-level `cache_control` field can cover the conversation tail in the same request.